A trade magazine editor is wary of a reporter's plan to use an AI-connected data tool for a story on startups. Her first question is where the numbers about private companies come from.

For Crunchbase MCP, the Crunchbase listing in the Claude marketplace that brings private market data into AI tools and agents, Crunchbase names three inputs to its dataset. The first is the aggregated activity of 80M users. The second is 1,000+ public sources. The third is people: 600k+ data team members, VC (venture capital) partners and subject-matter experts. Crunchbase claims that its dataset is the only one combining all three. The editor now has a stated account of the data's origins to weigh, keeping in mind that the figures and the claim of uniqueness are Crunchbase's own. Crunchbase also says that questions asked through Crunchbase MCP return a sourced answer.